**Q: Any rule of thumb for how many words a model parameter gets in a Clinical Trial Forecast report?**

There is one. The style guide of Anthropic's Clinical Trial Forecast skill (`prompts/STYLE_GUIDE.md` in `anthropics/life-sciences`) offers what it calls "a useful test". The words spent on a parameter should be roughly proportional to its swing in the tornado, the sensitivity display showing how far each parameter moves the estimate. The guide also sets an approximate cutoff: anything below about 2 percentage points of swing is a table row, not a section. By that test, a parameter with a swing of 1 percentage point would be confined to a table row, and more prose would go to the parameters with larger swings.